A blog-research agent has a shared request builder that attaches the same history-trimming settings to every call. A developer adds a "summarize now" button that fires when an article outline is finished, and the new request goes through the same builder.

The button uses on-demand compaction, a Messages API beta (header `compact-2026-09-04`, select models) triggered by `"compaction": {"type": "summarize"}`. The existing settings live in `context_management`, the field for context editing and threshold compaction. One request can't hold both `compaction` and `context_management`, so the builder must drop the latter on the summarization call.

A second rule affects later turns: threshold compaction (`compact_20260112`) can't run on any request that carries the signed summary block. The SDK tool runner omits `context_management` from its compaction request, but it can't compact while that field has a compaction edit, so each runner should use one kind.